**Can I record the message ID and model name as soon as a Claude stream opens, or do those only show up at the end?**

You can record them right away. The opening event of a Claude Messages API stream, `message_start`, holds a `Message` object whose `id`, `role`, `model` and `usage` are already filled in:

```sse
event: message_start
data: {"type": "message_start", "message": {"id": "msg_1nZdL29xx5MUA1yADyHTEsnR8uuvGzszyY", "type": "message", "role": "assistant", "content": [], "model": "claude-opus-5-6", "stop_reason": null, "stop_sequence": null, "usage": {"input_tokens": 25, "output_tokens": 1}}}
```

What this object lacks is anything that depends on the generated answer. `content` is an empty array at this point, and both `stop_reason` and `stop_sequence` are `null`. The text arrives later in content block events, and the stop reason is reported in a `message_delta` event.